**Q: I believed the organization picker in Linked billing listed only organizations you can actually link. A user says it shows ones that can't. Bug?**

That's expected. On the approval page for Linked billing (the beta Claude Platform OAuth feature where a customer's organization pays for your app's usage), a person who belongs to several Claude Platform organizations can get the **Select an organization** screen even when just one of them can link. In that case the screen also lists those that can't. The screen is skipped when the person belongs to only one Claude Platform organization. An organization with only a Claude subscription doesn't count as one, so a member of one Platform organization plus a subscription-only organization skips the picker.